**Q: I've defined an agent and an environment in Claude Managed Agents. What actually does the work?**

A session does. In the Claude Managed Agents beta, a session is a running instance of an agent within an environment, and it performs a specific task and generates outputs.

The two things you have so far describe the setup. The agent specifies the model, system prompt, tools, MCP servers and skills. The environment specifies where to run: an Anthropic-managed cloud sandbox or a self-hosted sandbox. Your next step is to start a session for a task, say a coding job for a coding assistant agent, and stream the agent's responses.

Sessions are stateful resources, and their transcripts persist until you delete them.